The Contribution Policy of Anthropic's Computer Use Demo quickstart (in `anthropics/claude-quickstarts`) separates two kinds of change. Bugfixes and documentation updates that address correctness issues are always welcome. Feature additions, refactors, and documentation updates that go beyond correctness count as major changes, and these are accepted "at the sole determination of the maintainers." Each major change must be submitted in a separate Pull Request.